**Anthropic's webinar on Claude agents in financial services**

"Claude for Financial Services: Putting agents to work" is an on-demand webinar from Anthropic. Anthropic describes it as a practitioner's session on Claude capabilities specifically for financial services. The session has two stated aims. One is to show Claude taking on the analyst- and operations-grade work that fills a practitioner's day. The other is to walk through how to deploy an agent against common workflows, with that agent wired into the data and tools the team already uses.

A working demo serves the first aim. Claude agents run representative financial services workflows of two kinds, deal-side and operations. Each is run end to end, and on the documents and data that such workflows actually use.

For the second aim, the webinar teaches scoping, which here means fitting an agent to a specific role on a team. Scoping involves three decisions: which workflow the agent takes on first, which tools and data are the right ones to connect, and where the agent hands work back to the person.

The two parts share a concern with real working materials. The demo uses the documents and data that belong to each workflow, and the scoping lesson asks a team to connect an agent to the right tools and data for its role.